**Personal, project-only variables for Claude Code**

For an environment variable that should affect your own Claude Code sessions in a single project, leaving teammates and your other projects alone, use the `env` block of `.claude/settings.local.json`. Watch its source-control status if you make the file manually: in that case adding it to gitignore is your task. The automatic gitignore treatment happens when Claude Code itself saves a setting to the file.